# Help desk answers: Claude Code starts, but some organization settings are missing

These answers apply to Claude Code under server-managed settings (Claude for Teams or Claude for Enterprise) on a machine that already has a cached copy of them.

**Most of our policy is active, so why is part of it missing?**
Cached settings load right at startup while Claude Code fetches a fresh copy in the background. Certain items are held until that fetch confirms the payload: `modelPricing`, `managedMcpServers`, withheld environment variables, changes to the built-in guard from a cached plugin list, and, where device-deployed (endpoint-managed) settings list or enable their own plugins, the organization standing of a plugin that only a cached list enables. They remain held until a fetch succeeds.

**Why does `/usage` show list prices?**
The cached `modelPricing` value isn't used before the session's fetch confirms it. In the meantime, both `/usage` and the status line report costs at list price.

**Where are the organization's MCP servers?**
Servers provided through `managedMcpServers` (Claude Code v2.1.259 or later) also depend on confirmation. Claude Code gives the fetch up to 30 seconds before it connects MCP servers. After a failure or timeout, the session opens without the organization's servers and `/status` reports this. The servers connect when a later fetch confirms them.

**What does the warning about a cached policy mean?**
The startup fetch failed, but the cache hasn't expired, so Claude Code tells you in interactive sessions and in Claude Desktop's Code tab that the cached policy is in effect. Expect the cache to expire 24 hours after the last successful fetch. Server-managed settings require network access to `api.anthropic.com`.